**We have a desktop program with no API at all. I figured that rules out getting Claude to do anything in it. True?**

It doesn't rule it out. With computer use enabled, Claude Cowork can open and operate native applications on your machine, and clicking through software that has no API is one of the things it can do that way. It can also edit a PowerPoint or fill a form in a desktop tool. Two conditions matter. Computer use has to be enabled, and you need to be in Cowork, the mode where you delegate a job to Claude, because reaching desktop apps is something that Claude Chat cannot do.